Whatever a caller in Claude Code reads as settings should arrive without being rewritten by a hook from a person's installed plugin, and that matters too for the policy reads made by the security plugin itself. Settings events that are not reads face a separate condition: when a plugin raises one, it goes through only if a person caused it. Both rules apply to the `settings.*` events and come from the sec-default mod, which routes these events past the user tier of installed plugins.